**Not sitting through a two-hour eval**

Some evals of a Claude-powered app finish in minutes and others need hours. Nobody should have to watch a blocked conversation for that long, so the `/claude-api hillclimb` session stays available to the user while the runner works and learns that the runner has exited from a completion notification. The setting behind this behavior, in interactive sessions and in SDK sessions that stay open, is `run_in_background: true` on the single `Bash` call that launches the eval command.